**One declaration for a zoom-less, cached computer use setup**

A team's virtual desktop returns full screenshots, but nobody has written the handler for region captures yet. They also want the tool definition covered by prompt caching. Leaving zoom enabled and answering its calls with errors is the wrong approach; the member should be withheld. In a Claude API request, both needs fit in the `computer_toolset_20260801` entry, through `configs` for the zoom switch and `cache_control` for the breakpoint:

```json
{"type": "computer_toolset_20260801", "configs": {"zoom": {"enabled": false}}, "cache_control": {"type": "ephemeral"}}
```